An engineer at a federal benefits agency has inherited a decades-old COBOL system. Her agency already uses Anthropic's government desktop app for chat, and she asks whether the coding tool comes with it, and whether logging in and running the model would leave the authorized environment.

Claude Code is now included in the Claude for Government Desktop app. Anthropic states that its sign-in and its inference (the step in which the model processes a request and produces a reply) both run through the FedRAMP High boundary. FedRAMP is a certification for cloud services, and Claude for Government is Anthropic's FedRAMP High product. She can use Claude Code from the same Desktop app that provides Chat. Anthropic describes Claude Code as reading legacy systems, documenting unrecorded logic, writing tests and moving modules to modern languages, with engineers signing off on every merge.